Complaints about late deliveries seem to be growing at a meal-kit company, and the operations manager wants to know whether that impression holds up across the months. He also wants a few real customer remarks to bring to a meeting. The Unwrap plugin in the Claude marketplace describes itself as covering each of these needs. According to its listing, users can "Pull in customer feedback themes and anecdotes, filter by metadata and analyze trends with issues over time." For the manager, themes would show the recurring subjects in the feedback, and anecdotes would supply individual customer stories. Filtering by metadata would narrow the feedback to the part he cares about, and trend analysis would show how the delivery issue changes over time. These capabilities are the listing's own claims about the plugin.